**Q: Here's my worry: I review the group precedence, decide it's good, switch Claude Code managed settings to group mode, and meanwhile another admin has rearranged the groups. Can I make the switch conditional?**

Yes. Send the current `rbac_group_order` and `rbac_group_order_version` along with the new `mode` to the Update Claude Code Managed Settings Configuration endpoint, `POST /v1/organizations/claude_code/managed_settings/configuration`:

```json
{
  "mode": {"type": "rbac_groups"},
  "rbac_group_order": ["rbac_group_012rppKaSVsmTo6NqRDXQXNF"],
  "rbac_group_order_version": "<version from your read>"
}
```

The mode then switches only if the RBAC (role-based access control) Group order hasn't changed since your read. If it has, you get `409`, and you read it again and retry. List every group that has settings, each once, in the order you read. The Claude Code Managed Settings API is in beta for Claude Enterprise organizations only; include `anthropic-beta: ce-claude-code-managed-settings-2026-10-06`.